**Making uploads readable inside a Managed Agents sandbox**

Up to 500 files can be placed in one Claude Managed Agents session for the agent to read. They land beneath `/mnt/session/uploads/` as read-only mounts, so the agent can open them but cannot write to them. Each file is first uploaded through the Files API and then attached with its own entry in the session's `resources[]` list, using the resource type `file`:

```
{type:"file", file_id, mount_path}
```